The `code` key in a Claude apps gateway policy is where you put a setting such as `attributionProject` to include Claude Desktop's Code tab in a group's spend total. First meet the conditions for applying `code` settings in the Code tab. In the same edit that adds the setting, rename every `cli` block to `code` so the gateway can start. Even then, spend from Cowork, Chat, and other Code tab sessions can be missing from the total. Logging by group needs Claude Code v2.1.327 or later on gateway replicas and developers' machines.